"What exactly will this pull, and what can it write to?" asks the ops lead at a pet-sitting marketplace, reviewing a change that connects a bookings MCP server to Claude. The reference Docker Compose file for MCP tunnels on Claude Platform (research preview) answers both questions.

It uses two images, `cloudflare/cloudflared` and `us-docker.pkg.dev/anthropic-public-registry/images/mcp-proxy`, each pinned by SHA-256 digest. The `cloudflared` and `mcp-proxy` services share this hardening:

```yaml
user: "65532:65532"
read_only: true
security_opt:
  - no-new-privileges:true
cap_drop:
  - ALL
```

That means a non-root user, a read-only filesystem, no privilege escalation and no Linux capabilities. The proxy mounts `./config/mcp-proxy.yaml:/etc/mcp-gateway/config.yaml:ro` and `./data:/data:ro`, both read-only. `cloudflared` gets the tunnel token as the `TUNNEL_TOKEN` environment variable. The organization remains responsible for adapting this reference to its own security requirements.